A small company sells a warehouse-scheduling agent that customers deploy in different clouds. The agent needs to recall past scheduling decisions from week to week, and the lead developer wants to know where such recall will work before she builds on it.

Claude's memory tool covers this: Claude saves what it learns in files under `/memories` and reads them in later conversations, while the application runs the file operations. The tool is supported through the Messages API, with all models, on seven platforms:

- Claude API
- Amazon Bedrock
- Amazon Bedrock (bedrock-runtime)
- Claude Platform on AWS
- Claude Models on Google Cloud (Anthropic managed)
- Claude Models on Google Cloud (Google managed)
- Microsoft Foundry

Its status is stable on each of the seven. A customer on Microsoft Foundry, on AWS or on Google Cloud can thus have an agent that uses the memory tool.